Anthropic's general advice for summarizing older turns on the Claude API is to use the on-demand kind wherever it is available, and one place where it is unavailable is message threads. An application built on threads cannot use compaction on demand. The kind under which threads are covered is the one that the API triggers at a configured input token count, compaction at a token threshold. Both kinds are beta features.